`schema_enforcement_failed` needs its own case in a Claude Messages API `stop_reason` handler whenever the application uses structured outputs or strict tools. Models later than Claude 5.5 can return it when output doesn't match the schema. A default branch that treats unlisted values as complete would accept that response. In this Python sketch, returning `None` stands for discarding it:

```python
def handle_response(response):
    match response.stop_reason:
        case "schema_enforcement_failed":
            return None  # discard; don't run its tool calls
        case _:
            return next(
                (block.text for block in response.content if block.type == "text"),
                "",
            )
```